**Decision guide: should you pay to keep the Claude API prompt cache warm?**

An application that uses prompt caching on the Claude API responds faster while calls are reading the cache, because a read skips reprocessing of the cached prefix and lowers time to first token (TTFT). The weak spot is the first request after a quiet spell, which is slow by comparison. Three measures serve that same gap: pre-warming the cache, choosing a longer cache duration (the TTL), and sending keep-alive requests.

*Does a user see that first request?* If nobody is waiting on it, as with an unattended background job, pre-warming is not justified on latency grounds. Pre-warm only where a person experiences the delay, for example someone opening a chat assistant after it has sat idle.

*Is enough of the prompt cached to matter?* The time saved rises with the cached portion. With a long prompt the difference can be large. With a short one it may be too small to measure, however good the cost saving looks. If caching does not move the seconds for this workload, treat it as a cost matter and not as a way to cut latency.

*What does each option cost?* None of the three is free. Pre-warming, the longer duration and keep-alives are all billed. Write the cost of each next to the seconds it saves, and choose from that comparison.

Since the three options are aimed at one problem, it makes sense to set them side by side, using timings from the application's own traffic pattern.